**What ends a command that prints endlessly in Claude Code**

A shell command that keeps producing output can't do so without bound when Claude runs it. Long output is first trimmed for Claude's view: a valid result past about 30,000 characters becomes a preview and a file path, and a failure past about 10,000 becomes an excerpt. Volume can also end the command itself. Once output goes beyond 5 GB, Claude Code stops the Bash tool command.